**I'm getting `User OAuth refresh failed (HTTP 404)` in Claude Code behind our LLM gateway. Is the gateway misconfigured?**

Not necessarily. This error appears on Claude Code v2.1.358 or earlier when you signed in without an API key. Those versions send the request to renew your sign-in to the gateway, and a gateway whose only job is serving models has no way to renew it.

Updating is the fix: from v2.1.359 onward, Claude Code renews the sign-in at `platform.claude.com`. Your release channel may not offer that version yet. In that case, set a credential that your gateway accepts, which overrides the sign-in.